**Q: We turned memory off in Claude Desktop on our cloud provider. How do we make sure that memory notes aren't copied when we move to Claude Enterprise?**

If you did it with `mcp__memory` in `disabledBuiltinTools`, leave that entry in the policy or profile. When a bootstrap server sends the entry, copy it into the policy or profile. Claude also skips the migration of memory on any computer whose Claude Code managed settings set `autoMemoryEnabled` to `false`. Either method requires Claude Desktop 20.24353.0 or later.

To migrate memory instead, remove the `mcp__memory` entry and have users restart Claude (third-party), meaning the app on your cloud provider, before the configuration change. Anthropic turns on the migration of memory separately for each organization.